The operating system and the tools already on a machine decide how to get a command-line client for the Claude API. A Linux or WSL user without sudo rights can run `curl -fsSL https://platform.claude.com/install/ant.sh | sh`, and that script works on macOS too. A Mac user with Homebrew can run `brew install anthropics/tap/ant`. Someone with Go 1.26.11+ can build from source with `go install github.com/anthropics/anthropic-cli/v2/cmd/ant@latest`. All three routes install `ant`, the Anthropic CLI.